**Q: I'm modeling types for the Claude API's organization Invites resource. Can I treat `OrganizationInviteActor` as a single object shape?**

A: No, `OrganizationInviteActor` is a union type, meaning that a value is one of several alternative types. Its definition reads:

```
OrganizationInviteActor = OrganizationInviteUserActor or OrganizationInviteServiceAccountActor or OrganizationInviteAdminAPIKeyActor or 2 more
```

That makes five variants in total. Three appear by name in this definition: `OrganizationInviteUserActor`, `OrganizationInviteServiceAccountActor` and `OrganizationInviteAdminAPIKeyActor`. The remaining two are counted as "2 more". Code that branches on only the three named variants does not cover the whole union, so your model should leave room for the other two.